**Flexport plugin: network search tools**

The Flexport plugin in the Claude marketplace has five tools whose names share the prefix `network_search_`:

- `network_search_addresses`
- `network_search_company_entities`
- `network_search_google_addresses`
- `network_search_hs_codes`
- `network_search_ports`

Together they make up five of the plugin's 16 listed tools. Two of the five have "addresses" in their names, and the remaining three are named for company entities, HS codes and ports.